**Code review: counting human refusals in Claude Code `-p` and Agent SDK sessions**

The change under review is a Python helper that reads attributes of `claude_code.tool_decision`, the OpenTelemetry event for tool permission decisions, from non-interactive `-p` and Agent SDK sessions:

```python
def label(attrs):
    if attrs["source"] in ("user_reject", "user_abort"):
        return "person said no"
    if attrs["source"] == "config":
        return "policy working as intended"
    return "other"
```

**First branch.** In these sessions `"user_reject"` doesn't prove that anyone answered. A call matching a deny rule in personal settings can report it in place of `"config"`. The accept values behave the same way: an allow rule in personal settings can produce `"user_permanent"`, and a session grant can produce `"user_temporary"`.

Merging the two values also hides a difference. Both are treated as rejects, but `"user_abort"` means that no answer was given. In Agent SDK and `-p` sessions it includes a turn interrupted while a `canUseTool` or `--permission-prompt-tool` request was pending, and elsewhere it covers cases such as `Esc` at an MCP tool or WebFetch prompt. `"user_reject"` is an explicit "No", or `Esc` at a Bash, PowerShell or file permission prompt in the interactive CLI.

**Second branch.** Claude Code also reports `"config"` when the permission prompt request fails, for instance when `canUseTool` or the `--permission-prompt-tool` tool returns an invalid result, or the input stream closes while the request is pending. The label would present a bug in our callback as healthy policy.

**Suggestion.** Return the raw `source` and keep `tool_use_id` in the output. Hooks are passed the same `tool_use_id`, so we can correlate each event with what our hooks captured.